A batch review comes back in Slack and one of the files you expected is not in it. The thing to look at is sharing: Claude Tag sees a connected tool through the account used for that connection, and its reach ends at whatever that account is able to see. The fix goes through an admin. Ask them to share the absent document with the connected account so that Claude can read it.